**Three kinds of evidence about an OpenShell sandbox, compared**

The NVIDIA OpenShell quickstart for Claude Managed Agents (anthropics/claude-quickstarts) offers three ways to inspect a session's sandbox, and each answers a different question.

| Evidence | What it shows | What it leaves out |
|---|---|---|
| The agent's report | The result of each command it ran | Any record independent of the agent |
| OpenShell's log | Program, destination and reason for each connection and request | Filesystem denials |
| `openshell-prover` | Whether the sandbox's policy allows more than `policy.yaml` | Anything about what an agent did |

**The report.** In the five-command test session, writes to `/workspace` and `/tmp` succeed and the other three commands fail. The `/etc` write ends in `Permission denied`, `curl https://example.com` in `curl: (7) Failed to connect`, and `curl https://api.anthropic.com/v1/models` in a 403 body with `"error":"policy_denied"`, which marks a disallowed route on an allowed host.

**The log.** Its `ALLOWED` and `DENIED` lines come from OpenShell itself. Adding `--level warn` would hide them.

```sh
openshell logs "$sandbox" --source sandbox -n 500 | grep -E 'ALLOWED|DENIED' | grep -v SSH:
```

**The prover.** It compares two policies: the sandbox's exported one, and a boundary made by filling in the `SESSION_ID` and `ENVIRONMENT_ID` placeholders of `policy.yaml`. The variables `$session`, `$environment` and `$sandbox` hold the session ID, environment ID and sandbox name.

```sh
sed -e "s/SESSION_ID/$session/" -e "s/ENVIRONMENT_ID/$environment/" policy.yaml > boundary.yaml
openshell sandbox get "$sandbox" --policy-only > sandbox.yaml
openshell-prover check sandbox.yaml --boundary boundary.yaml
```

Exit 0 with `result: within_boundary` means the sandbox allows nothing the file does not. `result: exceeds_boundary` names a counterexample and exits 1, and any exit code other than 0 is treated as drift. Network rules on a started sandbox can be changed with `openshell policy update`, whereas no command changes its `filesystem_policy`, `landlock` or `process` settings.